# Worked Example: A To-Do File in Claude's Memory Directory

This illustrative trace follows a request to Claude Opus 5.6 (`claude-opus-5-6`) on the Claude API with `{"type": "memory_20250818", "name": "memory"}` in `tools`. The memory tool is stable and needs no beta header. Each JSON object is the `input` of a `tool_use` block, which the application's handler runs before replying in a `tool_result` block.

The developer wrote no memory instructions. The API supplied them in the system prompt because the tool was present: view the memory directory first, record progress along the way, and assume interruption, since the context window might be reset at any moment. The first call checks for earlier work:

```json
{"command": "view", "path": "/memories"}
```

With an empty store, the next call makes a file from `path` and `file_text`:

```json
{"command": "create", "path": "/memories/todo.txt", "file_text": "- Draft reply\n- Send reply\n"}
```

The handler returns `File created successfully at: /memories/todo.txt`. A step is then added between the two lines:

```json
{"command": "insert", "path": "/memories/todo.txt", "insert_line": 1, "insert_text": "- Proofread reply\n"}
```

Because `insert_text` lands after line `insert_line`, the new item becomes line 2, whereas `0` would have placed it at the top. The result is `The file /memories/todo.txt has been edited.`

Suppose an ambiguous edit arrives next:

```json
{"command": "str_replace", "path": "/memories/todo.txt", "old_str": "reply", "new_str": "response"}
```

The word `reply` is on lines 1, 2 and 3, and `old_str` has to appear verbatim exactly once. The handler leaves the file alone and returns a "No replacement was performed" message that lists those line numbers and ends with "Please ensure it is unique". An `old_str` of `Draft reply` would succeed, while `Write reply` would fail with the variant saying that it did not appear verbatim in the path.